**Practice exercise: will this Claude API request work?**

In the Messages API, `tool_choice` accepts `auto` (the default, where Claude decides), `any` (force some provided tool), `tool` (force a named tool) or `none` (no tool calls). Judge each setup before reading its answer.

**1. Claude Fable 5.2 with `{"type": "any"}`.**
It fails with a 400 error. Eight models refuse both `any` and `tool`: Claude Fable 5.2 and 5.1, Claude Mythos 5.2 and 5.1, Claude Opus 5.6 and 5.5, and Claude Sonnet 5.6 and 5.5.

**2. Claude Sonnet 4.6 with `thinking: {"type": "enabled", "budget_tokens": 10000}` and a forced `calculator` call.**
This combination is unsupported. That `thinking` value is manual extended thinking, which permits only `auto` or `none` on every model. Switch to `auto` and tell Claude in the prompt when `calculator` should be used.

**3. Claude Opus 5.6 with `auto` and a prompt that says to call `calculator` for any arithmetic.**
This is the right pattern for a model that rejects forcing. One duty remains: Claude Opus 5.6 might still answer directly, so the code has to look for a `tool_use` block (the content block that represents a call) and must not presume one.

**4. The same setup, with the tool described only as "Does math."**
The request is well formed, but the definition is weak. Description detail is the leading factor in tool performance. A rewrite should cover the tool's function, the situations where it applies and those where it doesn't, the meaning and effect of each parameter, and its limitations.